**Tool-use event types and the permission each one carries**

`agent.tool_use`, `agent.mcp_tool_use` and `agent.custom_tool_use` are the events that report tool calls in a Claude Managed Agents session. With async tools enabled at session creation, a Python client reacts to each one as it arrives, using its `evaluated_permission`. The value `ask` starts a confirmation thread for all three types. The value `allow` starts a worker thread only for a custom tool, and `deny` runs nothing. An unrecognized value on a custom tool call raises an error. Below, `confirm` and `run` are the client's own functions.

```python
is_custom = event.type == "agent.custom_tool_use"
if event.evaluated_permission == "ask":
    threading.Thread(target=confirm, args=(event,), daemon=True).start()
elif event.evaluated_permission == "allow" and is_custom:
    threading.Thread(target=run, args=(event,)).start()
elif is_custom and event.evaluated_permission != "deny":
    raise RuntimeError(f"Not running {event.id}: its permission is {event.evaluated_permission}")
```